A birdwatching startup has a website and a React Native phone app, and its founder would like both to call Claude directly to describe sightings, with no server in between.

Neither plan works out of the box with the Anthropic TypeScript SDK (`@anthropic-ai/sdk`). Web browsers appear among its runtimes, but they are disabled by default to avoid exposing API credentials. React Native is not supported at this time.

The calls can instead live on a supported runtime such as Node.js 20 LTS or later (non-EOL versions), Bun 1.0 or later, Cloudflare Workers or Vercel Edge Runtime, with the site and the app talking to that service. Anyone interested in another runtime environment can open or upvote an issue on the `anthropics/anthropic-sdk-typescript` GitHub repository.